A product manager has to brief her team on what happens between an employee asking an AI research assistant a question and the report coming back. She wants an ordered walkthrough she can put on a whiteboard.

The illustrative single-agent research example in Anthropic's guide "Building Effective AI Agents" gives one, in eight steps:

1. User query
2. Initial analysis
3. Skills in action
4. Task decomposition and planning
5. Parallel tool execution
6. Iterative analysis and refinement
7. Data synthesis and correlation
8. Result generation

In the guide's hypothetical, Claude is the one agent carrying out all eight. It assesses a question about remote work productivity tools, applies skills (packaged specialist knowledge), plans its approach, runs a web search and a database query together, refines its queries, correlates the findings and writes consolidated results.